**Q: I had `always_ask` on a custom tool in `anthropic_beta_bedrock_agent`. Deleting the `permission_policy` block puts it back to the default, doesn't it?**

Not on Amazon Bedrock. The Anthropic Terraform provider's documentation for this resource says that removing `tools.custom.permission_policy` resets it to the default, `always_allow`, except on Amazon Bedrock. There, removing it keeps the current value, but editing or moving the list entry can reset it.

`anthropic_beta_bedrock_agent` defines a Managed Agents agent on Amazon Bedrock, so the exception covers your case, and deletion alone leaves `always_ask` in place. To name the default policy in the configuration instead, write:

```terraform
permission_policy = { always_allow = {} }
```